**Q: Our cleanup job sometimes wipes the temp folder while `claude -p` is still working in it. Does that kill the session?**

No. When the working directory of a `claude -p` run (Claude Code's non-interactive mode) is deleted partway through, the session keeps running. An Agent SDK session behaves the same way.

You will notice two effects. If a turn begins while the directory is gone, Claude Code emits a warning message in `stream-json` output, the newline-delimited JSON format you select with `--output-format stream-json`. Shell commands also fail, and they go on failing until the directory exists again. A process that is still alive therefore doesn't prove that its commands are succeeding, so watch the stream for that warning.